During an outage at a video streaming service, engineers are already working with Claude in the incident channel when someone grants it access to the deployment repository. The on-call developer wonders whether her script should also post a note so that Claude learns of the change.

The grant was made by attaching a Claude Tag Bundle, a named set of access such as repositories and plugins, through the Claude Tag API. That API is in beta and available to Claude Enterprise organizations only. After the attach request, Claude Tag itself tells running sessions in the channel that their access changed.

The same notice follows a workspace attachment, going to running sessions in that workspace. In Python, both kinds of attachment use `client.beta.organization.claude_tag.bundles.targets.create`, with a target `type` of `slack_channel` or `slack_workspace`.